Interactive connectors are Claude connectors that display live, interactive apps directly inside a conversation. An ordinary connector response is text only, but an interactive one renders an interface, such as an analytics dashboard, a task board or a design tool, that can be used without leaving the chat. With Asana connected, for example, a question about project status can make Claude open the Asana board in the conversation. The user can check off tasks and update statuses there while continuing to talk to Claude.